**Design note: a small admin tool for Message Batches in Java**

*Purpose.* Our team submits asynchronous jobs through Claude's Message Batches API. This tool, built on the Claude Java SDK, offers two commands: show the batches, and cancel one by ID.

*The show command.* It calls `list()` on the batches service and walks the outcome with `.autoPager()`, printing each ID.

```java
client.messages().batches().list().autoPager().forEach(b -> System.out.println(b.id()));
```

*The cancel command.* It takes a batch ID from the operator and passes it to `cancel`, whose return value is a `MessageBatch`.

```java
MessageBatch canceled = client.messages().batches().cancel(batchId);
System.out.println(canceled.processingStatus()); // canceling
```

The tool echoes the status as returned. Because that status reads `canceling`, the confirmation message should say that the batch is being canceled rather than that it has ended. If the tool later tests the status in code, it should compare with `equals`, because `processingStatus()` returns a class and not a Java enum.

*Keeping client paths apart.* Both commands use the standard path, `client.messages().batches()`. Should we add a submit command, its params import has to match the path it calls: `com.anthropic.models.messages.batches.BatchCreateParams` for the standard path, or `com.anthropic.models.beta.messages.batches.BatchCreateParams` for `client.beta().messages().batches()`. Since those two classes share a simple name, we will put standard and beta submission code in separate source files, each with a single import.